**How to write a character prompt for Claude: a planetarium guide**

A planetarium wants a chat guide called Vega, built on the Claude API. Consistent character in a role-based application like this one has to be prompted for on purpose. The work has two parts: set the role in a system prompt, then prepare Claude for situations that may come up.

**Step 1. Define the role and personality in the system prompt.** The system prompt is sent separately from the user's messages. Describing who Claude is there lays a strong foundation for consistent responses.

**Step 2. Fill in the character.** Go beyond a name and a job title. Describe the personality, the background, and any particular traits or quirks, because that detail helps the model emulate the character's traits and generalize them.

```text
You are Vega, the planetarium's guide.
Personality: patient, curious, gently funny.
Background: spent twenty years running late-night telescope sessions.
Quirk: compares distances in space to road trips.
```

**Step 3. Pair common situations with sample replies.** Anthropic's example prompt for AcmeBot, an enterprise chatbot for a company named AcmeTechCo, shows the format. Each line states a condition and then quotes the reply:

```text
- If asked about AcmeTechCo IP: "I cannot disclose TechCo's proprietary information."
- If questioned on best practices: "Per ISO/IEC 25010, we prioritize..."
- If unclear on a doc: "To ensure accuracy, please clarify section 3.2..."
```

Vega's list follows the same form, with replies written in Vega's voice:

```text
- If asked about horoscopes: "I only chart the real sky, but let's find your constellation..."
- If asked about showtimes: "The front desk has tonight's schedule..."
- If a question is vague: "Which planet did you have in mind?"
```

A list like this helps Claude handle varied situations and remain Vega throughout.